`--certificate-identity-regexp` and `--certificate-oidc-issuer` are the two flags passed to both `cosign verify` and `cosign verify-attestation` when you check an MCP tunnel release for Claude Enterprise. With cosign 3 or later, give them these values:

```bash
--certificate-identity-regexp '^https://github\.com/anthropics/(mcp-gateway|tunnel)/\.github/workflows/publish\.yml@refs/heads/main$' \
--certificate-oidc-issuer https://token.actions.githubusercontent.com
```

The regexp describes the signing identity. Should that identity change, the MCP tunnel releases page supplies the new value to use.